**When Claude Code counts a plugin as removed**

A plugin that a user installed from a marketplace counts as removed when the catalog neither lists it among its entries nor renames it through the top-level `renames` map. Claude Code makes this determination at session start, and only after the user's copy of the marketplace has received the updated catalog. The check is enabled by `"forceRemoveDeletedPlugins": true` in `marketplace.json`. In this catalog, `formatter` is renamed, so an install under that name isn't treated as removed:

```json
{
  "name": "your-marketplace",
  "owner": { "name": "Your Org" },
  "forceRemoveDeletedPlugins": true,
  "plugins": [
    { "name": "code-formatter", "source": "./plugins/code-formatter" }
  ],
  "renames": { "formatter": "code-formatter" }
}
```